**Q: Claude API from Python. What do I pip install? Is Python 3.9 OK?**

The package for the Anthropic Python SDK is called `anthropic`:

```bash
pip install anthropic
```

Python 3.9 is too old. The SDK requires Python 3.10 or later, so upgrade the interpreter in your project's environment before you install. That one command gives you the base package for calling the Claude API. Some cloud platform integrations and the optional `aiohttp` backend for async code are added through pip extras, but the base install is the starting point.